The "Granularity" paragraph of the `Workflow` tool description covers two sizing questions in Anthropic's Python orchestration mode example for the Claude API (`claude-opus-5-6`), where `Workflow` is a custom tool that runs subtasks as parallel agents. On scope, each subtask should address a distinct concern, component or question. On count, the number should follow what the user asked for, from roughly ten at most for a typical focused module review to more for a broad audit.

```python
"Granularity: scope each subtask to a distinct concern, component, or question rather "
"than per line or per file section. Scale the count to what the user asked for: a "
"focused review of a module of a few hundred lines rarely needs more than about ten "
"subtasks; a broad audit of a large codebase can justify more.\n\n"
```